Priya's team shipped a Claude-powered tool that pulls fields from supplier invoices. It passed its tests before launch, so she archived the test script. Two months later a colleague reworded the prompt, and a new supplier began sending invoices in a layout nobody had tried.

That test script was an eval, a set of cases that each pair an input with the answer expected for it, and it should have kept running. Two things keep changing in a Claude application after launch. The team edits the prompt, and an edit can break answers that used to be right. Real inputs also change, until they stop looking like the tested ones. So Priya should run the eval in two places: on every prompt edit before it ships, and on live traffic, the real requests her app handles, afterward.